A developer working on Google Cloud can use Anthropic's managed agents through Claude Models on Google Cloud (Anthropic managed), where support is in beta. The same beta status applies on Amazon Bedrock, on Claude Platform on AWS and on the Claude API. The feature is called Claude Managed Agents, and `managed-agents-2026-04-01` is the value of its beta header.